# Worked example: proving that an Agent SDK session skipped a directory's hooks

A `SessionStart` hook runs when a session begins. This experiment uses one as a marker to show whether a TypeScript Agent SDK session honors hooks from its working directory.

**Setup.** Make a test directory containing a `.claude/settings.json` with a `SessionStart` hook that writes a file. Put that directory's path in `cwd`:

```typescript
import { query } from "@anthropic-ai/claude-agent-sdk";

for await (const message of query({
  prompt: "What files are here?",
  options: {
    cwd: "/path/to/untrusted-project",
    settingSources: ["user"],
  },
})) {
  console.log(message);
}
```

**Run A, with the option.** Execute the program as shown, then look for the marker file. It is absent, because `settingSources: ["user"]` tells the session to skip the directory's settings, hooks and `.mcp.json` servers.

**Run B, without the option.** Delete the `settingSources` line and execute the program again. The marker file now exists. The session loaded the project's configuration and ran the hook without showing a trust dialog.

| Run | `settingSources` | Marker file |
| - | - | - |
| A | `["user"]` | Does not appear |
| B | Removed | Appears |

**What Run A leaves unproven.** A missing marker does not mean that no code from the directory can run. The account that runs the process may have user-level hooks and MCP servers, and these still run in the working directory under `["user"]`. If one such hook has the relative command `./check.sh`, the script that executes is the directory's own `check.sh`.

The Python SDK spells the same option `setting_sources=["user"]`, and the experiment works the same way there.